Some of Tomás's prompts at a translation agency come with sample inputs from past jobs, and others are brand new with none. He had been keeping two scripts for inventing test inputs, one for each case. The Python function `format_prompt_template_for_synth_evals(prompt_template, examples=None)` in the Claude Cookbook notebook "Generate synthetic test data for your prompt template" covers both. It holds two meta-prompts, which are instructions asking Claude to write a test case for a template, and picks one with `if examples:`. A non-empty list of `{variable: value}` dictionaries selects the version with an `<examples>` block. `None` or an empty list selects the version without one.

```python
template = "Translate into Portuguese: {{TEXT}}"
# no <examples> block
format_prompt_template_for_synth_evals(template, [])
# with an <examples> block
format_prompt_template_for_synth_evals(template, [{"TEXT": "Your order has shipped."}])
```